`anthropicaws.NewClient` builds the Go SDK client for Claude Platform on AWS, the Anthropic-operated access to Claude through AWS. It takes a context and an `anthropicaws.ClientConfig` value. The module is installed with `go get github.com/anthropics/anthropic-sdk-go/v2`, and its `aws` subpackage is imported under the alias `anthropicaws`.

```go
import anthropicaws "github.com/anthropics/anthropic-sdk-go/v2/aws"
```

```go
anthropicaws.NewClient(ctx, anthropicaws.ClientConfig{})
```